Forty trucking fleets send maintenance questions to Claude through one diagnostics assistant. Twelve of them have turned out to be eligible for handling without retention, and the backend developer needs a design that treats the twelve differently from the rest.

On Claude Platform, offering zero data retention (ZDR) to end customers works by splitting traffic. For the models that the company's ZDR terms cover, requests are separated into two groups, and one way to do that is a workspace for each:

| End customers | Data retention for their requests |
| --- | --- |
| Eligible | ZDR |
| Not eligible | Standard |

Workspaces suit the job because ZDR applies to a workspace on Claude Platform. The developer routes the twelve eligible fleets to the workspace with ZDR and the other twenty-eight to the workspace with standard data retention.